Halfway through a casual exchange with Claude about last quarter's donations, a nonprofit fundraiser realizes that she wants a full donor update with some visuals. She wonders whether she has to start over somewhere else and set everything up again.

In the unified Claude experience that Anthropic announced on September 16, 2026, she does not. Claude Cowork had been a separate place for bigger work and Claude Design a place for visual work. Anthropic says Claude can now figure out what a task needs, so what Cowork and Design can do is available from any conversation. The context, skills, and connectors she already has come along as well. She simply asks for the donor update in the conversation she is in. Design inside conversations was in beta on paid plans at the announcement.